SECURITY.md in the GitHub repository anthropics/claude-tag-plugins is the security policy for a set of plugins that connect the @claude agent to common SaaS services. Anthropic maintains the repository. The file says that Anthropic's security program is managed on HackerOne, and it asks that any validated vulnerability in the repository's functionality be reported through the HackerOne submission form, which it links directly.